`Result` is the only part of an `OfUserToolConfirmation` event that differs between approving and refusing a paused Claude Managed Agents tool call. In the Go streaming pattern (Anthropic Go SDK, beta namespace), the `client.Beta.Sessions.Events.Send` call sits outside the approval check, so it runs for every event whose `EvaluatedPermission` is `ask`. A denial is therefore transmitted just as explicitly as an approval.

```go
// current is the paused event; result holds the allow or the deny constant
_, err := client.Beta.Sessions.Events.Send(ctx, session.ID, anthropic.BetaSessionEventSendParams{
    Events: []anthropic.BetaManagedAgentsEventParamsUnion{{
        OfUserToolConfirmation: &anthropic.BetaManagedAgentsUserToolConfirmationEventParams{
            ToolUseID: current.ID,
            Result:    result,
        },
    }},
})
```